# FAQ for MCP server authors: user reports about tasks in Claude Code

An MCP task is the reply that a server can give to a long-running `tools/call` in place of a finished result. The MCP tasks extension defines its messages.

**How does my server know that a call may become a task?**
On a protocol revision 2026-07-28 connection, read `params._meta["io.modelcontextprotocol/clientCapabilities"]`, which every request carries. Look for `"io.modelcontextprotocol/tasks": {}` under `extensions`. Claude Code leaves it out of a `tools/call` request that can't become a task.

**Why is the extension missing on calls from claude.ai chats to my tool with a view?**
Calls from a chat's main conversation omit it when the tool's `tools/list` entry names an MCP App view to all clients. Complete the work and put the output in the `tools/call` response.

**A user sees `status requests come back with errors; retrying…`. What should they do?**
They should wait while Claude Code retries. The same holds for `the server rejected this task's id; asking again…`.

**Which message points at my server's logs?**
When the user reports `status requests to server '<name>' came back with errors, and none succeeded in 300s`, check the server's health or logs.

**What about `server '<name>' is not configured in this session; the task may still be running on it`?**
If a claude.ai connector is still loading, the user waits for it. Otherwise they restore the server under the same name and resume the session again.

**A user edited my server's connection settings while a task ran. What happens?**
They may see a message beginning `server '<name>' was reconfigured to a different transport since this task was created`. They need to put back the earlier settings, such as the URL, command, args, env, headers or timeout, and resume the session again.